An integrations engineer wrote a request for a brand-new export from memory and got an HTTP 400 saying a variable was "used in position expecting type" something else.

The tres-report-create skill of the TRES Finance plugin for Claude Code has two rules for newly added reports. First, Claude takes `exportType` from `availableReportTypes` and uses it verbatim as `exportFormat`, never inventing a value. Second, Claude declares each variable with the type that `introspect` reports instead of relying on memory. The skill says this alone prevents the 400 "used in position expecting type X" failures.

The usual types serve as a sanity check:

- `outputFormat` is `ReportOutputFormat`
- `currency` is `String`
- `timestamp_*` is `DateTime`
- list filters are `[String]`

Declaring `outputFormat` or a timestamp as `String` is a mistake the engineer should check for.